**Faster first tokens for requests that contain images**

A Claude API application that uses vision and wants responses to start sooner should check whether its images are larger than the task calls for. Uncached input tokens delay the first token on each call that carries them, and images are part of the input. Matching the picture's detail to what the task requires reduces that load. The lever here is image resolution, and like other input reductions it should be confirmed on an eval.